Omar wrote an MCP server for his team's inventory system. One of its tools returns a small widget with product photos from a public website. In a Code session of Claude Desktop on third-party (3P), the widget appears, but the photos don't load, although the widget names the photo site.

Widgets that MCP servers return are MCP Apps, and naming the site is only half of the requirement. Claude Desktop itself applies the egress allowlist, `allowedEgressHosts`, to a widget that one of the session's own MCP servers returns. The widget loads only from public websites that meet both conditions: the widget names them, and the list contains them.

Omar asks his administrator to add the photo host to `allowedEgressHosts` by name, since MCP Apps follow only the list entries that aren't objects. A listed site that the widget doesn't name stays unavailable to it.